One exemption applies to `clear_tool_uses_20250919`, the tool result clearing strategy in the Claude API's beta context editing feature. With async tools, an application can answer a tool call with `status: "running"`. The strategy never clears a call answered that way, and it never clears any of that call's results. The exemption outlasts the call: results remain protected after it has ended. As a consequence, the call's tokens stay in the prompt.